A backend developer is building her agent on the Agent SDK rather than running it in Claude Code. She likes the ideas in a repo full of shell scripts but is unsure whether they apply to her.

For Agent SDK users, anthropics/cwc-long-running-agents is a pattern reference. Its shell hooks translate one-to-one to `PreToolUse`/`Stop` callbacks in the SDK.

The repo's README suggests two ways to begin. To scaffold an SDK agent from inside Claude Code, she can install the `agent-sdk-dev` plugin from anthropics/claude-plugins-official and ask Claude to build an agent that implements whichever of the repo's primitives she wants. For a hand-written starting point, she can use the autonomous-coding quickstart in anthropics/claude-quickstarts or the agent-sdk-workshop curriculum at anthropics/agent-sdk-workshop.